`docker compose ps` shows the end state of a no-gap change to a Claude Enterprise MCP tunnel, the Docker Compose procedure that moves a single host from one Compose project to a second. Run in the deployment directory after the last step, without `-p`, it lists the containers of the new project. By then the first project has been stopped and removed. The last step has also written the new project's name to `.env` as the value of `COMPOSE_PROJECT_NAME`, after deleting any earlier line for that variable.